**Accepted values for `openTelemetry` in the Anthropic TypeScript constructor**

*`new Anthropic({ openTelemetry: ??? })`. Object or boolean?*

Two forms are available in the Anthropic TypeScript SDK: a configuration object, or the literal `false`. The object sets up how the client traces its calls with OpenTelemetry, for instance by naming the tracer provider and a content mode. Passing `false` produces a client whose tracing is turned off.

```typescript
const client = new Anthropic({
  openTelemetry: { tracerProvider: provider, traces: { contentMode: "content" } },
});
const quietClient = new Anthropic({ openTelemetry: false });
```

In this snippet `provider` is an OpenTelemetry `TracerProvider` that you created earlier. Both clients can exist in the same program, as they do above, because the option is given to each constructor separately.